To pause spending during a rewrite, the maintainer of a birdsong-journal app denied bulk jobs on the service role, but the in-app chat kept calling Claude. Claude Platform on AWS treats the two paths as separate IAM actions. `CreateInference` authorizes `POST /v1/messages`, and `CreateBatchInference` authorizes `POST /v1/messages/batches`. Denying either one leaves the other working, in both directions: a deny on `CreateInference` alone would have left batches open. Stopping all model calls takes a deny on both, attached to the service role:

```json
{
  "Version": "2012-10-17",
  "Statement": [
    {
      "Effect": "Deny",
      "Action": [
        "aws-external-anthropic:CreateInference",
        "aws-external-anthropic:CreateBatchInference"
      ],
      "Resource": "*"
    }
  ]
}
```

A Deny-only policy grants no permissions itself, so it sits alongside the role's existing Allow policy.